**Decision guide: the three criteria behind Augment Code's choice of Claude on Google Cloud**

Augment Code, a maker of AI coding tools for enterprise codebases, tested multiple AI models before selecting Claude on Google Cloud. Anthropic's case study gives three main reasons, each of which answers a question that the company faced.

**Does the model understand code well enough?** Augment regularly tests the available models by having contractors work on real-world code tasks, and the case study says Claude consistently performed well. Co-founder Scott Dietzen said, "Sonnet has abilities beyond other code models," referring to Claude Sonnet without a version number. He also said, "We switched our production site to Claude in a weekend based on the quality."

**Can customer data be protected?** Augment implemented a system that requires users to verify access before they view any codebase. It combined that control with what the case study calls SOC 2 Level 2 certification and with Google Cloud's infrastructure. Chief Scientist Guy Gur-Ari explained, "Everything stays inside Google Cloud. This makes our security story very clean and simple to explain to users."

**Is the infrastructure reliable?** CTO and co-founder Igor Ostrovsky said, "Google's core cloud services are stable—no networking or DNS issues. With Google Cloud, we can adapt quickly to changes." Augment's implementation also uses several Google Cloud services for model experimentation.

The first criterion, code understanding, concerns the model itself. Security rests on Augment's own access system and certification together with Google Cloud, while the reliability judgment concerns Google's services.